**Q: Besides copying three years of statements and making them tie, what else should I tick off when extracting from a 10-K?**

The data extraction checklist in the SEC filings reference of Anthropic's 3-statement-model skill (model-builder plugin, anthropics/financial-services) has four more items. Identify the reporting currency and the scale, meaning whether figures are in thousands or millions. Extract the debt maturity schedule from the Notes to Financial Statements. Extract depreciation and amortization (D&A) detail or useful life assumptions. Note any non-recurring or one-time items so they can be normalized. These sit alongside the 3 years of income statement, cash flow and balance sheet history and the yearly Net Income and Cash checks.